Sofia operates the authorization server for a design studio's Model Context Protocol (MCP) tools. To spare developers some paperwork, she has let it accept any return address that begins with the studio's domain name. A tester then shows her a crafted sign-in link that lands users on a lookalike page.

This is open redirection: an attacker crafts a malicious redirect URI to steer users to a phishing site. The MCP authorization specification (version 2026-07-28) counters it with exact matching against registered addresses, and gives each party a duty. MCP clients MUST have their redirect URIs registered with the authorization server. Authorization servers MUST validate exact redirect URIs against those pre-registered values.

A "begins with" comparison is not exact. Sofia has every client's redirect URIs registered in full and accepts a request only when its URI matches a registered value exactly.